# Worked Example: Calling Bedrock from Java and Reading the HTTP Status

A developer wants to point the Anthropic Java SDK at Amazon Bedrock's `bedrock-mantle` endpoint and look at the HTTP details of a Messages call.

**Dependencies.** Cloud support is packaged apart from the base library, so the Gradle build lists two artifacts with matching versions:

```kotlin
implementation("com.anthropic:anthropic-java:3.27.0")
implementation("com.anthropic:anthropic-java-bedrock:3.27.0")
```

**Backend.** A `Backend` is the platform-specific piece that the client builder accepts through `.backend()`. The Bedrock artifact contains two of them. The `bedrock-mantle` endpoint calls for `BedrockMantleBackend`. Had the target been the `InvokeModel` API on the `bedrock-runtime` endpoint, the right class would be `BedrockBackend`. Both can be created with `fromEnv()` or `builder()`.

```java
AnthropicClient client = AnthropicOkHttpClient.builder()
    .backend(BedrockMantleBackend.fromEnv())
    .build();
```

**Raw response.** To see the status code and headers, the developer inserts `withRawResponse()` before the method call. Here `params` is a `MessageCreateParams` object built earlier.

```java
import com.anthropic.core.http.Headers;
import com.anthropic.core.http.HttpResponseFor;
import com.anthropic.models.messages.Message;

HttpResponseFor<Message> message = client.messages().withRawResponse().create(params);

int statusCode = message.statusCode();
Headers headers = message.headers();
```

The same prefix works on any HTTP method call in the SDK, and it also gives access to the raw response body.

**Typed result.** The variable `message` now holds an `HttpResponseFor<Message>` instead of a `Message`. The developer still needs the typed object, so one more call deserializes it:

```java
Message parsedMessage = message.parse();
```

The program ends up with the status as an `int`, the `Headers` object, and the parsed `Message`, all from one request.